# Design note: identity and permissions in Claude's Microsoft 365 connector

For work or school accounts, the Microsoft 365 connector acts on behalf of a signed-in person. It supports user-level access only; service principal authentication isn't supported.

**Basic permissions**

| Permission | Purpose |
|---|---|
| `User.Read` | Sign in and read user profile (basic requirement) |
| `openid` | Sign in with organizational account |
| `offline_access` | Maintain access to data |
| `email` | View email address |
| `profile` | View basic profile information |

Write permissions are requested as part of the updated consent set, but they are used only when write tools are enabled.

**Separation between tenants.** A tenant is an organization's Microsoft Entra ID directory. The connector's server uses the common tenant configuration, so it accepts tokens from any Microsoft Entra ID tenant. Every user's token carries the organization's tenant ID in the `tid` claim, and that value is validated. To call the Graph API, the connector relies on the On-Behalf-Of (OBO) token exchange, and the resulting tokens are automatically scoped to that user and that tenant. The design of Microsoft Graph's OAuth 2.0 implementation cryptographically prevents cross-tenant token access.

**A separate sign-in for sensitivity labels.** Connecting a tenant for sensitivity labels is its own sign-in, performed by a Microsoft Entra administrator. It uses four permissions: `openid`, `profile`, `User.Read`, and `SensitivityLabel.Read`. They serve to check the administrator's role and to read the tenant's list of labels. This sign-in reads no files and no email. The label checks that the connector itself performs need no permissions beyond those already in its permissions list.